"Analytics API key" is a second name for one configuration of the Enterprise Admin API key, the credential that a Claude Enterprise organization uses for its management and reporting APIs. The name applies when `read:analytics` is the key's sole scope. You can't start with the key itself: get access to the Claude Enterprise Analytics API first, and create the key with `read:analytics` after that.